**Our practice profile says to spot-check 10% of Kira's output. I assume the handoff skill sticks to that sample and doesn't start by re-reading everything. Is that how it's written?**

Yes. The ai-tool-handoff skill in the corporate-legal plugin of Anthropic's claude-for-legal repository says it does not entirely replace the bulk-review tool's output with its own judgment. When the practice profile at `~/.claude/plugins/config/claude-for-legal/corporate-legal/CLAUDE.md` says to spot-check 10%, the skill tells Claude to "check 10%, not 100%." Under the skill's spot-check procedure, the batch is accepted if the error rate is low, and the sample is widened if errors are found.